**`client.beta.files` and `client.beta.skills` in newer SDKs**

`client.beta.files` and `client.beta.skills` no longer send the `files-api-2025-04-14` and `skills-2025-10-02` beta headers, and they return the same shapes as `client.files` and `client.skills`. The change, dated August 27, 2026, is in these Claude SDK versions:

- Python 1.2.0
- TypeScript 0.122.0
- Go 1.68.0
- Java 2.59.0
- Ruby 1.67.0
- C# 12.44.0

A request that still sends the beta headers keeps receiving the beta shapes.